**What happens to an export file nobody can identify**

A plant's export folder may contain a file whose name pattern and header signature match nothing known. In the Claude for Manufacturing plugin, that file is reported by name and put aside rather than quietly passed over, guessed at, or parsed in the hope that it fits. Files that are recognized get the same visibility, because Claude states what each one was taken to be. This behavior belongs to the Discover step, the first step in the workflow of the data-consolidate skill.